Jason Deniega, Product Manager at Quillit (Civicom's qualitative research product that uses Claude), said in Anthropic's case study that "Accuracy and peace of mind around data concerns are top priorities for our clients." The case study describes the implementation of Claude as straightforward. Deniega also commented on the working relationship: "We're very satisfied with Claude's performance and the support from our Anthropic account manager."